A client reading the `text/event-stream` response of the claude-cookbooks research-agent server (Anthropic's `claude_agent_sdk/hosting/` example) has three kinds of event to handle. Serialized SDK messages, whether SystemMessage, AssistantMessage or ResultMessage, arrive under `event: message`. Errors come with data of the form `{"message": "..."}` under `event: error`. The signal that the turn is complete is `event: done`.